Renewing the server certificate of a manually provisioned MCP tunnel means signing a new one with the CA's private key. Manual installs of Anthropic's Helm chart version 2.1.0 have no cert-renew CronJob, and MCP tunnels on Claude Platform remain in research preview. The CA's two files go to different places: the Claude Console is where the certificate `data/ca.crt` is registered, while a location that is both durable and secure must hold the key until renewal. That key file is `data/ca.key`.